`disable_parallel_tool_use` is a field of `tool_choice` in a Messages API request. Set to `true` alongside the browser use tool (`browser_toolset_20260801`), it makes Claude return at most one member call per turn rather than a batch of several. It suits an executor, the application code that drives the browser, that can run only one call for each round trip. The cost is that a task takes more round trips. The field to include within `tool_choice` is:

```json
"disable_parallel_tool_use": true
```